Dietitians at a diabetes clinic use a meal-plan tool that runs in a HIPAA-enabled Claude API organization. After an update meant to total up carbohydrates by running code, requests come back with a `400`:

```json
{
  "type": "error",
  "error": {
    "type": "invalid_request_error",
    "message": "The requested features are not available for HIPAA-configured organizations: code_execution."
  }
}
```

The request includes a feature that isn't eligible under HIPAA readiness. Whatever follows the colon is what the API refused, here `code_execution`. Remove it from the request and retry.

A successful retry doesn't show that the remaining features are covered, because this error can't be relied on to catch every uncovered feature. The clinic's signed Business Associate Agreement (BAA) is the official source of truth for coverage, and it needs checking before protected health information goes through any feature.